**Decision guide: which MLflow Skills capability fits the problem?**

The MLflow Skills plugin contains 11 specialized skills for working on AI agents with MLflow. Together they span the agent improvement loop, from adding tracing to code, through systematic evaluation, to targeted issue fixing with regression tests. The cases below match common situations to what the plugin provides.

**The agent's runs are not being recorded.** Automatic tracing instrumentation addresses this by adding tracing to the code. It is offered for both Python and TypeScript and works across popular frameworks, among them CrewAI, OpenAI, LangChain and LangGraph.

**The agent failed and the reason is unclear.** Trace analysis and debugging apply here. A trace is the record of an agent's run, and this capability exists to root-cause failures.

**Quality has to be measured.** Structured agent evaluation is the fit. It relies on scorers, which grade the agent, and these can be built-in or custom.

**A known issue needs repair.** The fix workflow, which the plugin's Claude marketplace listing calls disciplined, writes regression tests before it makes any changes. Such tests detect whether a problem comes back.

**A question about MLflow itself has come up.** The prompt "search MLflow docs for [topic]" queries the official MLflow documentation.

**Overall performance figures are wanted.** Asking "query my MLflow metrics" fetches aggregated performance data.